**Worked example: a log-investigation agent on Claude Fable 5.1**

An engineer builds an agent that reads server logs, forms a hypothesis about a failure, and fetches more evidence over many rounds. The job has two halves: collecting data quickly and judging it carefully.

*Step 1: use adaptive thinking.* With `thinking: {type: "adaptive"}`, available on Claude 4.6 and later models and Claude Mythos Preview, Claude decides when to think and how much. Long-horizon agent loops are a recommended use, and thinking is especially helpful for reflection after tool use. In this mode Claude reasons more on complex queries and at higher effort levels. It can answer an easy query directly, although how often it does so varies by model.

*Step 2: batch the reads.* Three log files have no dependency on each other, so they should be fetched in one round. The engineer uses an instruction in `<use_parallel_tool_calls>` tags: make all independent calls in parallel, call tools sequentially when one call's parameters come from an earlier result, and never use placeholders or guess missing parameters. Prompting of this kind can raise an already high success rate to about 100 percent.

*Step 3: deliver that instruction repeatedly.* Because the model is Claude Fable 5.1 and the loop is long, the harness sends the parallel-calls instruction as a turn-scoped system message following every round of tool results.

*Step 4: shape the thinking between calls.* Reasoning that happens between tool calls is called interleaved thinking, and a prompt can steer it:

```text
After receiving tool results, carefully reflect on their quality and determine optimal
next steps before proceeding. Use your thinking to plan and iterate based on this new
information, and then take the best next action.
```